An office manager at a nonprofit cannot pay for AI access for everyone and has to decide who gets it. Montgomery County Food Bank's Claude customer case study shows one approach. Of a staff of 46, about 14 held paid Claude seats. Jay Martin, Marketing and Communications Manager, reserved those seats for people who would use tools such as Claude Cowork in depth. He also showed each team how to build a Claude project that holds its own documents. Tools then varied by job. Martin used Claude in Chrome daily for form building and website editing, while the Programs, Sourcing and Operations teams used Claude in the food bank's Microsoft apps to build slide decks, dashboards and one-pagers.